**Replacing a guessed margin**

Felix added a hard-coded 80px gap to the bottom of his bike-repair booking form so that Claude's message box wouldn't cover it. The number is a guess, and he wants the real one.

His form is an MCP App, an interactive interface inside Claude's conversation. The host passes layout hints through `hostContext`, including the safe area, the region that the mobile navigation bar and chat input don't obscure. `hostContext.safeAreaInsets` holds `top`, `right`, `bottom`, and `left` as pixel values. In this JavaScript, `root` is the app's root container element:

```js
const { top, right, bottom, left } = hostContext.safeAreaInsets;
root.style.padding = `${top}px ${right}px ${bottom}px ${left}px`;
```

For a scroll-snap container, such as his list of time slots, Felix applies the same values as `scroll-padding`, so items come to rest inside the visible region.